A Canva Doc, according to the artifact style guide of Anthropic's small-business plugin, accepts only headings, paragraphs, bold, italics and lists. Skills delivering under the plugin's `canva` output preference adapt their content to that limit. Each table is turned into a list with one line per row, and charts, images and links are left out of the doc.